# Code Review: A Linux Launch Script for Claude Code Behind a Proxy

A teammate submitted this script. The team's proxy accepts `http://` connections and uses basic authentication, and Claude Code's gRPC telemetry is meant to go through it.

```bash
export HTTPS_PROXY=http://username:password@proxy.example.com:8080
export NO_PROXY="localhost 192.168.1.1 example.com .example.com"
```

**The credentials are in the right position but should not be literal.** Claude Code does take basic-authentication credentials inside the proxy URL. A password written into a script is the problem; draw it from an environment variable or secure credential storage.

**The space-separated `NO_PROXY` is valid.** Claude Code accepts a list split by spaces or one split by commas, and `NO_PROXY="*"` would bypass the proxy for all requests.

**The `localhost` entry does nothing for WebSockets.** Claude Code never proxies its WebSocket connections to `localhost`, `::1` or `127.0.0.0/8`, so those connections need no loopback entry.

**The gRPC settings are missing.** The gRPC exporter disregards uppercase variables on Linux and macOS. Add `https_proxy` with the proxy's `http://` URL, which Claude Code's other requests will also use, and `no_proxy` with every `NO_PROXY` host. The lowercase list is stricter: commas only, and no spaces, ports or `*`.

The revised version:

```bash
export HTTPS_PROXY="http://${PROXY_USER}:${PROXY_PASSWORD}@proxy.example.com:8080"
export NO_PROXY="localhost 192.168.1.1 example.com .example.com"
export https_proxy="$HTTPS_PROXY"
export no_proxy="localhost,192.168.1.1,example.com,.example.com"
```

**Testing note.** These exports have to be in place before Claude Code launches. It reads shell variables once at startup, so test the change in a newly launched session.